**Where `CLAUDE_CODE_AUTO_MODE_MODEL` is ignored**

`CLAUDE_CODE_AUTO_MODE_MODEL`, Claude Code's environment variable for the Auto mode classifier model, has no effect on tasks or Code sessions in Claude Desktop on 3P when it is set in any of these places:

- a user's `~/.claude/settings.json`
- a user's shell profile
- the device's environment variables
- the variables that a user saves in Code

Before Claude Desktop 5.11492.0, Code sessions could use the value from the last three locations.